**Which fields describe a resource on an MCP server, and which ones can I skip?**

A resource definition in the Model Context Protocol (MCP) specification version 2026-07-28 includes `uri`, the resource's unique identifier, and `name`. Six further fields are optional, so you can leave them out:

- `title` is a human-readable name meant for display.
- `description` describes the resource.
- `icons` is an array of icons for display in user interfaces.
- `mimeType` gives the MIME type.
- `annotations` holds hints to clients about how to use or display the resource.
- `size` gives the size in bytes.

A Rust source file, for example, might have `uri` `file:///project/src/main.rs`, `name` `main.rs` and `mimeType` `text/x-rust`.